**I assumed a single `keep` value covered both thinking and tool results in Claude's context editing. Where does it go in Python?**

There are two, one per strategy, each counted in a different unit. Give each strategy its own object in `context_management["edits"]`, with thinking block clearing listed first as required. This Python SDK request to Claude Opus 5.6 uses the context editing beta:

```python
client = anthropic.Anthropic()

response = client.beta.messages.create(
    model="claude-opus-5-6",
    max_tokens=16000,
    messages=[{"role": "user", "content": "Search for news on battery chemistry."}],
    tools=[{"type": "web_search_20250305", "name": "web_search", "max_uses": 5}],
    betas=["context-management-2025-06-27"],
    context_management={
        "edits": [
            {
                "type": "clear_thinking_20251015",
                "keep": {"type": "thinking_turns", "value": 2},
            },
            {
                "type": "clear_tool_uses_20250919",
                "keep": {"type": "tool_uses", "value": 5},
            },
        ]
    },
)
```

The first `keep` retains thinking blocks for the last 2 assistant turns, a count that includes the turn in progress. The second retains the 5 most recent tool use/result pairs once tool result clearing activates.